A lawyer moves from a payments company to an advertising-technology firm and finds that issues she used to stop launches over barely get a mention. She asks why an assistant can't just apply one standard list of risks. The cold-start interview of the `product-legal` plugin in anthropics/claude-for-legal starts from the premise that product counsel is company-specific in a way other legal practices aren't. In its words, "What counts as a launch blocker at a fintech is an FYI at an ad-tech company." It also holds that the same feature is high-risk for a company under a consent decree and routine for a company the FTC has never heard of. For that reason the interview learns each company's risk calibration by reading its actual launch review docs.